**Q: My guess is that whether I can hide the toolbar in the Zoom Meeting SDK for Web depends on how I embedded it. Is that right?**

It can, yes. The web SDK has two views: Client View, loaded from the CDN and driven by `ZoomMtg.*` callbacks, and Component View, installed from npm and created with `ZoomMtgEmbedded.createClient()`. The Zoom plugin's Meeting SDK forum-questions reference (Anthropic's knowledge-work-plugins repository) says that for questions about "hide UI", "toolbar" or "meeting info", the first step is to confirm which view is in use. Its reason is that some UI changes are possible in only one of the two views, and some are not supported at all in either.